A regional bike-share operator is expanding to a second city, and its product manager has to set up everything new in Pushwoosh: another app, invitations for local staff, a token for the developers, a first campaign and a screen of charts to watch.

The creation tools in Pushwoosh ManyMoney, a plugin in the Claude marketplace that connects an AI client to a Pushwoosh project, include nine that bear on this setup:

- `create_account_group`
- `create_account_invite`
- `create_api_token`
- `create_application`
- `create_application_group`
- `create_campaign`
- `create_cloud_page`
- `create_dashboard`
- `create_dashboard_widget`

For the new city, `create_application` matches the app, `create_account_invite` the staff invitations, `create_api_token` the developer token and `create_campaign` the campaign. The charts correspond to `create_dashboard` and `create_dashboard_widget`. He would ask for each item in natural language from his chat.